A developer at a small analytics company has a coding assistant that already holds a session with an agent, and she now wants a "run" button that hands it a new task, such as profiling a slow function. Her product runs on Claude Managed Agents, a beta on the Claude API (beta header `managed-agents-2026-04-01`), where all communication with a session happens through events. The event that starts or continues the agent's work is `user.message`. With the Python SDK, she passes the session ID and a list of events, each carrying text content:

```python
client.beta.sessions.events.send(
    session.id,
    events=[
        {
            "type": "user.message",
            "content": [
                {
                    "type": "text",
                    "text": "Analyze the performance of the sort function in utils.py",
                },
            ],
        },
    ],
)
```

The same call covers both the first task and any follow-up. To watch the reply live, she opens the event stream before sending, because a stream delivers only events emitted after it opens.